Anthropic's advice on debugging Skills, from its November 19, 2025 article on creating them, is to test triggering and execution separately. Skills are custom instructions for Claude, and triggering means Claude calling a skill for a request. If a skill doesn't activate, the fix is to broaden its description and add use cases. If results are inconsistent, the fix is to add specificity to the instructions and include validation steps. Anthropic also recommends a test case library covering normal usage, edge cases and out-of-scope requests.